**My notes on Claude models are probably out of date. Which current one is the quickest and least costly, and what string goes in the `model` field? It's for a help desk triage service.**

That's Claude Haiku 5.5, and the model ID is `claude-haiku-5-5`. Among current Claude models it is both the fastest and the most cost-effective, which is why it suits support ticket routing, the job of sorting incoming tickets into predefined categories. In Python, you can keep the ID in a constant and pass it as `model` on each Claude API call:

```python
DEFAULT_MODEL = "claude-haiku-5-5"
```

If your triage needs deep subject matter expertise, a large volume of intent categories, or complex reasoning, the larger Sonnet model is the alternative to consider.